**Does any part of Claude Managed Agents qualify for HIPAA, maybe just the agent or environment endpoints as opposed to sessions?**

No part does. Claude Managed Agents (beta) is not eligible for HIPAA, and that status applies to all of its sub-features. The three applicable endpoints, `/v1/agents`, `/v1/sessions` and `/v1/environments`, share the same status, so limiting yourself to some of them changes nothing.

Permission policies, which control which agent, MCP and custom tool calls can run, fall under this as well. Don't confuse it with the zero data retention (ZDR) status, which is also "not eligible" but has an exception for self-hosted Managed Agents under Legacy ZDR. That exception concerns ZDR.